Four Zoom APIs read survey data: "Get survey answers", "Get survey instances", "Get survey info" and "Get surveys". The classic OAuth scope list in the partner-built Zoom plugin for Claude, in Anthropic's knowledge-work-plugins repository, places all four under each of two Survey Management scopes, and labels both scopes "View survey information". One of them is `survey:read:admin` and the other is `survey:master`.